The renewal-tracker skill in Anthropic's claude-for-legal commercial-legal plugin records two cancel-by dates per contract. `cancel_by_calendar` is the raw arithmetic, the term end minus the notice period, and `cancel_by_effective` is the last business day on which notice is effective. `cancel_by_roll_note` records why they differ. Every computed effective date also carries a provenance tag:

```yaml
cancel_by_provenance: "[model calculation — verify against the notice clause]"
```